**`block.type` checks for parsing Claude Opus 5.6 output in Python**

`block.type` identifies what each item in a Messages API response's `content` list holds, and it is the right basis for picking out text from Claude Opus 5.6. Position isn't reliable, since `thinking` blocks can precede the text. Both `content[0].text` and a stream handler that assumes the first block is text break on this model. With the Python SDK:

```python
for block in response.content:
    if block.type == "text":
        print(block.text)
```